**Q: I'm setting up Claude Code with Amazon Bedrock and the wizard died on me with "Timed out after 60s waiting for AWS." What was it waiting for?**

The Bedrock setup wizard in Claude Code verifies your credentials by calling AWS, with calls such as the credential lookup and the identity check. One of those calls didn't finish within the limit, so the wizard stopped waiting and failed the verification step. The full message reads:

```text
Timed out after 60s waiting for AWS. Check your network and proxy settings; if a credential helper needs longer to prompt you, raise CLAUDE_CODE_AWS_CHAIN_RESOLVE_TIMEOUT_MS.
```

The number in that line is your current limit. It is 60 seconds by default, and if you set `CLAUDE_CODE_AWS_CHAIN_RESOLVE_TIMEOUT_MS`, the message shows the limit you configured there.